# Three Data-Handling Skills in the Bio-Research Plugin Compared

Anthropic's Bio-Research plugin packages 11 MCP server integrations (data sources and tools) with 5 analysis skills: Single-Cell RNA QC, scvi-tools, Nextflow Pipelines, Instrument Data to Allotrope, and Scientific Problem Selection. Three of the five can be told apart by the input that they accept and the job that they do.

| Skill | Input | Job | Convention it follows |
|---|---|---|---|
| Single-Cell RNA QC | scRNA-seq data in `.h5ad` or `.h5` files | Automated quality control | scverse best practices |
| Nextflow Pipelines | Local or public GEO/SRA sequencing data | Running bioinformatics pipelines | nf-core pipelines |
| Instrument Data to Allotrope | Instrument output as PDF, CSV, Excel or TXT | Format conversion | Allotrope Simple Model (ASM) |

Single-Cell RNA QC works on single-cell RNA sequencing data. Its method is MAD-based filtering, and it comes with comprehensive visualizations.

Nextflow Pipelines offers a choice among three pipelines. The rnaseq pipeline addresses gene expression and differential expression. The sarek pipeline performs germline and somatic variant calling for WGS/WES (whole-genome and whole-exome sequencing). The atacseq pipeline analyzes chromatin accessibility.

Instrument Data to Allotrope differs from the other two in that its task is conversion. It takes the files that laboratory instruments produce and turns them into ASM format. Support extends to 40+ instrument types, among them cell counters, spectrophotometers, plate readers, qPCR and chromatography systems.

A plate reader's CSV export therefore goes to the Allotrope skill, an `.h5ad` file of scRNA-seq data goes to the QC skill, and a public GEO/SRA dataset goes to one of the nf-core pipelines.